**Should a business-facing contract summary cite section numbers and carry a "this is not legal advice" line, to be safe?**

Not under the stakeholder-summary skill in Anthropic's claude-for-legal repository (commercial-legal plugin). It tells Claude to omit both. Caveats about the summary not being legal advice are excluded because the stakeholder knows who sent it. The rest of its list of things to leave out:

- Section numbers.
- Defined terms in quotes.
- The word "notwithstanding".
- The word "indemnification", replaced by "they cover us if" or "we cover them if".
- Risk matrices with colored dots, unless this particular stakeholder has specifically asked for them before.